# Code review: tracking a profile's writable GitHub repositories

The Python function under review reads `ccr_agent_proxy_profile_updated` activities from the Compliance API (`GET /v1/compliance/activities`). Such an activity records a configuration update to a Claude Code agent proxy profile, a reusable bundle of access policy identified by `profile_id`.

```python
def apply(activity, writable):
    change = activity["github_access_changes"][0]
    writable |= set(change["repos_added"])
    writable -= set(change["repos_removed"])
```

**Indexing `[0]` is unsafe.** `github_access_changes` is optional, is empty when GitHub access did not change, and otherwise has one entry per affected GitHub App installation.

**Names are the wrong key.** The owner/name strings are display labels resolved at recording time. They may lag a rename, and a numeric ID stands in when no name is available. Access is enforced against IDs, so use `repo_ids_added` and `repo_ids_removed`, which follow the order of the name lists.

**Caps are ignored.** `repos_added` (now readable and writable) and `repos_removed` (no longer writable) hold at most 100 entries each, as do the ID lists. `repos_truncated` signals omissions, and `repo_count` gives the read-write total after the change.

**"all" breaks the arithmetic.** `access_mode` is "none", "list" or "all", and `previous_access_mode` appears only when the mode changed. The legacy "all", from policies created before per-repository grants were required, can no longer be assigned. It grants every repository, so `repos_added` and `repos_removed` are empty when a change involves it.

```python
def apply(activity, writable, needs_review):
    for c in activity.get("github_access_changes") or []:
        key = (activity["profile_id"], c.get("ghe_configuration_id"),
               c["github_installation_id"])
        modes = (c["access_mode"], c.get("previous_access_mode"))
        if "all" in modes or c["repos_truncated"]:
            needs_review.add(key)
            continue
        ids = writable.setdefault(key, set())
        ids.update(c.get("repo_ids_added") or [])
        ids.difference_update(c.get("repo_ids_removed") or [])
```